**Derived cost in eval results**

Derived cost is the cost of an eval row calculated from two things recorded for that row: the tokens it used and the Claude model that actually served it. The calculation applies that model's own prices, and its cache rates are part of them. Since the price of a cache read differs by model, no single figure is valid across all models. A flat assumed rate should never stand in for this calculation.